Matching Claude Code telemetry to the Claude apps gateway's audit log works through `request_id`, and since version 2.1.295 the two agree because the gateway puts a `request-id` header on successful inference responses. For support cases, what is needed is the ID issued by Amazon Bedrock, the Anthropic API or another upstream. That version began recording it in the gateway's `inference` audit event under the name `upstream_request_id`.